A graduate student has found a flaw in a popular image-parsing package. His draft message to the maintainer opens with a long stack trace and a block of tool output, and a classmate who reads it cannot tell what is actually broken.

Anthropic's advice on vulnerability reports, in "Preparing your security program for AI-accelerated offense", addresses this directly: state the bug and its impact in plain language. The standard Anthropic sets is that a maintainer should be able to understand what is wrong and why it matters from the first paragraph, without running anything. The student rewrites his opening as ordinary sentences saying what goes wrong and what the consequence is. The walk through the code path, the working reproduction and the proposed patch, which Anthropic also recommends, come after that paragraph.